**The `this is a proxy session token` answer**

Seeing `this is a proxy session token` where the token's claims would otherwise be printed is the expected sign that a Claude Code self-hosted runner registers through the self-hosted Agent Proxy (public beta). Printed claims mean this check hasn't passed. Test in a session that has no repository, and skip runners that register directly. The message comes from this command:

```bash
claude self-hosted-runner decode-token
```